**`PaymentRequiredException` and its equivalents across SDK languages**

`PaymentRequiredException` is the Java and PHP class for a `402` in the Anthropic SDK. For linked billing errors (Claude Platform OAuth, beta), the names are:

| Language | `402` | `403` | Code |
| --- | --- | --- | --- |
| Java | `PaymentRequiredException` | `PermissionDeniedException` | `errorCode()` |
| PHP | `PaymentRequiredException` | `PermissionDeniedException` | `getErrorCode()` |
| C# | `AnthropicPaymentRequiredException` | `AnthropicForbiddenException` | `ErrorCode` |
| Go | `*anthropic.Error` | `*anthropic.Error` | `ErrorCode()` |

Ruby has `Anthropic::Errors::PaymentRequiredError` and `Anthropic::Errors::PermissionDeniedError`. In Go, check `StatusCode`, as one type serves every status.